A security analyst knows a contractor was added to a scan project last month, but not how much the contractor was allowed to do there. The Compliance API records the level. In the feed at `GET /v1/compliance/activities`, the `claude_code_security_scan_project_member_updated` activity covers grants, changes and revocations of a person's access to a Claude Code Security scan project. Its optional `role` field gives the role granted to the member: full, view_triage, or view. The analyst finds entries whose `member_id` matches the contractor and whose `scan_project_id` matches the project, then reads `role`. For revocations the field is omitted, so a script that parses these entries should treat a missing `role` there as normal and not as bad data.